**`$.ui.status`, `$.ui.toast` and `$.ui.log` in Claude Code mods**

These three calls display text without starting a turn.

- `$.ui.status(text)`: a single line under the prompt, kept until changed, as in `⚠ my-mod: checks: 3 passing`.
- `$.ui.toast(text)`: a notification bearing the mod's name that vanishes after a few seconds. Fullscreen rendering draws a box at the top right. The classic renderer uses one line at the right under the prompt.
- `$.ui.log(text)`: a dim transcript line with the mod's name, unread by Claude.

The VS Code extension puts status lines and toasts above the prompt box and log lines in the conversation.